Finding out why users gave up can mean going through many session replays. Claude is able to read dozens of them in 1 run when the sessions arrive as compact structured data, and it can then surface the reasons users abandoned what they were doing. This claim is made in the Claude marketplace listing for the Fullstory connector, under the heading "Review sessions at scale."